Help-desk tickets at a paint manufacturer say that several plugins became usable in Claude Enterprise overnight. The engineer on duty sorts all plugins by last-modified time, finds nothing recent, and sees no event for any individual plugin.

That pattern fits a change to the marketplace's default installation setting, the value inherited by every plugin without an organization-wide setting of its own. When `default_installation_preference` changes through the Plugins API (`POST /v1/organizations/plugin_marketplaces/{marketplace_id}`), each plugin keeps its old `updated_at`, and no per-plugin events are written. The whole change is recorded as one `marketplace_updated` event.

The engineer should look for that event and read the marketplace's current default with the Python SDK and a `read:plugins` key:

```python
client = anthropic.Anthropic()

marketplace = client.organization.plugin_marketplaces.retrieve(
    "marketplace_01Lp8uM5qS1yG6tV3aW4kQ7r"
)
print(marketplace.default_installation_preference)
```